Copying a list of opening events from a scheduled deployment into a directly created session isn't always valid in Claude Managed Agents (beta). Both objects have a field called `initial_events`, yet the deployment's version takes an event type that the session's version doesn't accept. A developer reusing such a list should check for that type before passing it to a session. The type in question is `system.message`.